**Who ends up holding the session history in Claude Managed Agents, my team or Anthropic?**

That depends on who runs the service. With self-hosted Claude Managed Agents, where you run the server, its database, and the sandboxes, you store each session's transcript (its history) yourself. The conversation still travels outward in one way: every model call carries it to your inference provider, the service that answers the server's model calls, and what is retained from those calls depends on that provider's terms.

When Anthropic runs Managed Agents, Anthropic is the one storing transcripts, and it keeps them until you delete them. A legacy zero data retention (Legacy ZDR) arrangement doesn't cover those Anthropic-stored transcripts.